# How Far Claude's Access Reaches Under Computer Use

On Claude Team and Enterprise plans, the computer use beta has Claude take screenshots and work in applications directly. After an organization turns it on, each member approves apps in Claude Desktop, on a Mac or on Windows, and Claude works in those apps. Anthropic's changelog entry of November 20, 2026 attaches three warnings that describe the reach of this access.

The first concerns isolation. A sandbox is a barrier that keeps a program's actions apart from the rest of a system, and Anthropic states that none stands between Claude and a member's apps. It adds that what's on screen could lead Claude to take unintended actions.

The second concerns files. An approved app gives Claude a route to files outside connected folders, and through it Claude can open them, change them, or delete them. Folder limits and Read only don't apply. Suppose a member has connected one project folder and then approves an app that can reach documents stored elsewhere. Working in that app, Claude can edit or remove those documents even though their folder was never connected.

The third concerns time. Owners and Primary Owners can turn computer use off or change the App access lists, which block or allow apps, but either action can take about an hour or longer. Claude retains its earlier access until then. If an Owner blocks the app from the example above, Claude may still be able to work in it, and reach the same files, during that wait.